Whether an edit to a Terraform-managed Claude skill yields a new version or a replacement depends on what was edited. A skill is a directory of files with `SKILL.md` at its root. Editing one of those files results in a newly published version. Giving the skill a different `name` in `SKILL.md`, and renaming its directory along with it, causes a replacement instead. These rules apply to the `anthropic_beta_skill` resource of the Anthropic Terraform provider.

```terraform
# Editing this content publishes a new version.
file {
  path    = "sql-style/conventions.md"
  content = "- lowercase keywords\n- one clause per line\n- prefer CTEs\n"
}
```